Before agreeing to link his service software to anything, a plumbing business owner asks, "What will this thing actually be able to see?" The build-connector skill in Anthropic's Small Business plugin has Claude answer that question before the connector exists, whether or not anyone asks. Connecting first and mentioning scope only on request is listed as the bad approach, because an owner who doesn't know what a connector can see or do can't meaningfully say yes to it. The skill's example message states both the reach and the limits:

```
The Zapier connection needs ServiceTrade connected inside your Zapier
account. It'll see work orders and customers. It can't change anything or
see billing.

Connect it in Zapier under Apps → ServiceTrade — sign in there directly,
don't paste any password here.
```